**Q: Does fixing or extending an existing file, or writing docs, count as something I'm licensing under the claude-code-playground contributor agreement? I assume it does.**

Your assumption holds, as long as the work is original and you submit it intentionally. Version 2.2 of the claude-code-playground Individual Contributor License Agreement defines a "Contribution" as any original work of authorship, including modifications or additions to an existing work, that you intentionally submit to Anthropic, PBC for inclusion in, or documentation of, any product that the company owns or manages. The agreement calls those products the "Work." Edits to existing material and documentation both fit within that definition.